**Keeping injected credentials off cleartext in Sandbox Runtime's proxy**

Two outcomes are ruled out by default in Anthropic Sandbox Runtime's standalone proxy: a credential crossing the network unencrypted, and a request leaving without a header that its approval depended on. When the decider process approves a request that did not come through a TLS-terminated tunnel and asks to set headers on it, the proxy forwards nothing. There are two ways to get such traffic through: approve it with no header sets, or launch with `--plaintext-header-set`. Otherwise the client receives a 403 from `srt-proxy` carrying `X-Deny-Reason: plaintext_header_set`.